Jonas supports an engineering team whose Claude Desktop installs have `disableAutoUpdates` and `installedUpdateEnforcementEnabled` on. A newer version was installed days ago, yet some machines on Wayland sessions have never restarted into it, and a few laptops are running late.

The explanation is how `installedUpdateEnforcementHours` (integer 1–72, since version 3.6556.1) counts. Unset, it waits 72 hours and then for 10 minutes without input. Where the system reports no idle time, as in some Wayland sessions, an unset key never restarts, so Jonas has to set a number, such as 24.

The late laptops have other causes. The timer counts only time with the app open and the device awake, and the restart waits while Claude is mid-task on the device. On macOS with no number set, it also waits up to 72 hours while the keychain is locked.